**Where do I get the public keys to verify Claude's assertions? I was planning to download one and hardcode it.**

Don't pin a key. For Enterprise Managed Auth (Claude Team and Enterprise plans), your connector's authorization server discovers keys from the issuer of the identity assertion, the signed JWT Claude presents. Once `iss` has matched a trusted issuer, fetch `<iss>/.well-known/openid-configuration`, confirm its `issuer` equals `iss`, and load the key set from its `jwks_uri`. A Claude issuer's document isn't a full OpenID Connect configuration, so read those two fields yourself. Ignore any key or key URL in the assertion's header. Cache keys for as long as the response headers allow, and fetch them again whenever an unknown `kid` appears.